The takedown skill (`/ip-legal:takedown`) in the ip-legal plugin of Anthropic's claude-for-legal repository drafts and triages DMCA notices, and it tells Claude not to invent citations while doing so. Any cites that it includes are source-tagged, meaning labelled by where they came from, and flagged for verification. The skill's wording for the final part of the rule is "no silent supplement."